**Q: My rate-limited MCP Inspector load test shows lovely latency, yet it printed a warning on stderr about the planned load. Should I care?**

Yes. With `--load-rate`, a start slot is dropped when every worker is busy, so a server too slow for the target rate can report healthy latency while most of the planned load never ran. The Inspector warns on stderr when fewer than 90% of `plannedStarts`, the summary's count of planned call starts, were actually started.

You have three fixes: raise `--load-concurrency` so more calls can be in flight, lower the rate, or switch to open loop with `--load-open-loop`. Be careful with `--quiet`, which drops this warning. If you use that flag, check `droppedSlots` and `achievedRate` in the summary yourself.